**Keeping fine-grained tool streaming after a move to Claude Sonnet 5.6**

Applications on Claude Haiku 4.5, Claude Sonnet 4.5, or Claude Sonnet 4 may send the beta header `fine-grained-tool-streaming-2025-05-14`. For Claude Sonnet 5.6, that header should go, and combining it with a browser use or computer use toolset produces a 400 error. The replacement is set tool by tool rather than as a header. Every user-defined tool that needs the behavior gets this setting:

```json
"eager_input_streaming": true
```